**MCP approval and missing monitors in a repository plugin**

Suppose you trust a repository folder, its plugin loads in Claude Code, and yet the plugin's background monitors never start while its MCP servers still need to be approved one by one. Both effects are intended. Claude Code never loads monitors from a plugin that arrives through the repository, and it treats that plugin's MCP servers the way it treats a project `.mcp.json`. These are the limits on code-running components of a project-scope plugin.